Thinking context and caching, the behavior that governs which earlier thinking blocks a Claude model keeps, how they count against the context window and what invalidates the prompt cache, has stable status. It is stable on the Claude API, Amazon Bedrock, Amazon Bedrock (bedrock-runtime), Claude Platform on AWS, Microsoft Foundry, and Claude Models on Google Cloud in both the Anthropic managed and Google managed forms. The feature is eligible for zero data retention (ZDR), though restrictions apply to Covered Models.